The Complete Project Package is the output of Skill 8 (Integration and Synthesis) in the Bio-Research plugin's scientific-problem-selection skill. It consists of three documents. Document 1 is the Integrated Project Plan, 4-6 pages long, with timeline, milestones and resource requirements. Document 2 is Communication Materials: a 3-slide presentation, a 1-page summary, an elevator pitch script and talking points for different audiences. Document 3 is the set of Living Documents.